**`end_turn` has two meanings**

`end_turn` is the `stop_reason.type` that a Claude Managed Agents (beta) session puts on `session.status_idle` in two situations. One is that the agent completed its turn. The other is that you interrupted it. The follow-up is identical either way: when there is more for the agent to do, send a `user.message` event. That is the same event type used to begin the agent's work, so no separate "continue" event is involved.